An administrator of Claude Desktop on 3P has three choices for how users sign in to the local Microsoft 365 connector. To force the browser in all cases, choose `disabled`. To stop sign-in outright when the OS identity broker is missing, with no browser alternative, choose `required`, which Linux does not support and which versions before 1.49585.0 read as `disabled`. To prefer the broker and use the browser where no broker is available, keep the default, `auto`. These values belong to the `microsoftAuthBroker` configuration key.